An office manager at a growing design agency handles new hires: assigning roles, placing people in the right system groups, logging a background check done by hand, and periodically going over who can reach what. She wants to know which Sprinto tools concern staff.

The Sprinto plugin in the Claude marketplace helps authorized organization users manage people, and four listed tools concern people and access:

```
action__ACCESS_USER_REVIEW_ACTION
action__ADD_MANUAL_BG_CHECK
action__ADD_STAFF_ROLE
action__ADD_SYSTEM_GROUP_MEMBERSHIP
```

Taken by name, they cover a user access review action, a manual background ("BG") check, a staff role, and a system group membership. The listing gives only the names, and Anthropic says it cannot verify that the developer's tools will work as intended or that they won't change.